Volunteers maintaining a cycling club's membership site use an agent to write setup instructions. It asks to open the real settings file, and the maintainer wants to refuse while also pointing it to the sample file next to it, ideally in one step.

Claude Managed Agents allows both in the same event. When a tool call is waiting for approval, the client answers with `user.tool_confirmation`, and a deny can carry a `deny_message`:

```json
{ "type": "user.tool_confirmation", "tool_use_id": "sevt_def456", "result": "deny", "deny_message": "Read .env.example instead" }
```

The agent receives that text as the result of the rejected tool call, so it can change its approach. The field is optional, and a deny without it is valid. `tool_use_id` holds the `sevt_...` event ID of the call. The confirmation is accepted only for an event whose `evaluated_permission` is `"ask"`; for any other event it returns a 400.